The Export menu of a project moved from standalone Claude Design to Claude offers "All pages (.pdf)" and "All pages (.png)" to put every page in one file; keep the tab on screen until it finishes. "Entire project (.zip)" delivers every file, whereas HTML exports include only the page that is open. On an animation page, the download icon offers "Video (.mp4)," an export that pauses while the tab is in the background. If your browser can't export video, try Chrome on a computer.